A real-estate research tool runs its agent in two setups: an open-network one for development and the company's own servers for production. The developer wants listing research confined to one data site in both, but neither setup narrows what the agent finds online.

In Claude Managed Agents, environments with `unrestricted` networking and self-hosted environments do not limit `web_search` or `web_fetch`. The control that works in any environment is a domain filter, `allowed_domains` or `blocked_domains`, placed on the tool's entry in the `configs` array of `agent_toolset_20260401`:

```json
{
  "type": "agent_toolset_20260401",
  "default_config": { "permission_policy": { "type": "auto" } },
  "configs": [
    { "type": "web_search", "name": "web_search", "enabled": true,
      "allowed_domains": ["docs.example.com"] },
    { "type": "web_fetch", "name": "web_fetch", "enabled": true,
      "allowed_domains": ["docs.example.com"] }
  ]
}
```

Because the filter belongs to the tool configuration, the same restriction follows the agent into both setups.